An engineering manager weighing two ways to restructure a deployment pipeline does his best thinking out loud, and there is no colleague free to talk it over. Mark Mollenkopf, Director of Software Engineering at Mid-Ohio Food Collective, handles such questions by talking with Claude in voice mode. In Anthropic's case study of the organization he said, "One of the game-changing uses of Claude for me and members of my team has been using Claude in voice mode to have a two-way conversation on a particular topic." He uses it to work through infrastructure, architecture and pipeline options. The team's business analysts put it to a different purpose: they turn what they observe in the field into prototypes. The case study notes that much of the Food Collective's prototyping now starts as a conversation.